Marcus, a freelance web developer, types `/resume checkout` in the middle of a Claude Code session and gets an error. That morning, `claude --resume checkout` from his shell had shown him a filtered list to choose from, so he suspects that something broke.

Nothing did. The two forms of resuming by name treat an ambiguous name differently. `claude --resume <name>`, run from the shell, opens the session picker (the interactive list of saved conversations) with the name already filled in as a search term. `/resume <name>`, run inside a session, reports an error instead.

To reach the list from inside his session, Marcus runs the command with no argument:

```text
/resume
```

He can then press `/` to search and `Enter` to resume the highlighted session. Both forms resume directly when the name is an exact match.